`mcp_servers` is the array on a Claude Managed Agents agent that declares its MCP (Model Context Protocol) servers. Every entry needs three fields: `type`, set to `"url"`; `name`, which must be unique; and `url`, the server's endpoint using Streamable HTTP transport. An `mcp_toolset` in `tools` then points at the server by repeating its name in `mcp_server_name`:

```json
{
  "mcp_servers": [
    { "type": "url", "name": "linear", "url": "https://mcp.linear.app/mcp" }
  ],
  "tools": [
    { "type": "mcp_toolset", "mcp_server_name": "linear" }
  ]
}
```